**`--permission-mode` in Claude Code**

`--permission-mode` begins a Claude Code session in the permission mode that you specify. It overrides the `defaultMode` value from settings files.

```bash
claude --permission-mode plan
```

The flag accepts these values:

- `default`
- `acceptEdits`
- `plan`
- `auto`
- `dontAsk`
- `bypassPermissions`
- `manual`, which is an alias for `default`

Because `manual` is only another name, passing it starts the session in the same mode as passing `default`.